Agents defined by the workflow, in a Claude Managed Agents (beta) dynamic workflow run, are assembled from two sources. The system prompt comes from the workflow, which the session's agent wrote. The model is the session agent's model, and the `tools`, `mcp_servers` and skills are the session agent's too. Today such an agent receives all of them, but the API makes no promise of that. Each tool it receives keeps its permission policy. An agent listed in `workflows.predefined_agents` follows a different rule and uses its own configuration.